Lena is building a dashboard for a construction firm's project assistant. She needs to know when Claude begins a tool call, when it is still writing the input, and when it has finished, and she has been guessing from pauses in the traffic.

Streaming on the Messages API marks these moments explicitly. A tool call occupies a content block of type `tool_use`, which arrives in three stages. One `content_block_start` event opens it, one or more `content_block_delta` events fill it, and one `content_block_stop` event closes it. Each event carries the block's `index`. This excerpt shows one event of each kind:

```text
{"type": "content_block_start", "index": 0,
 "content_block": {"type": "tool_use", "id": "toolu_01",
                   "name": "lookup_project_status", "input": {}}}
{"type": "content_block_delta", "index": 0,
 "delta": {"type": "input_json_delta", "partial_json": "{\"project_"}}
{"type": "content_block_stop", "index": 0}
```

Lena can key her dashboard to these three event types.